Family trees lead anywhere. A genealogy service's agent might need a parish register site in one run and an immigrant-ship database in the next, so its developer cannot write a host list ahead of time.

That is the situation in which a Claude Managed Agents (beta) cloud environment uses `unrestricted` networking, the mode that lets sandbox code reach any internet host outside a general safety blocklist. Because anything in the sandbox can leave it, two precautions come with the choice. Secrets and sensitive files are kept out of the sandbox, and the agent receives only the credentials this task requires.

Two more measures are worth considering. The `bash` tool's permission policy, which governs approval of its commands, can be changed to `always_ask` or `auto`, since the default `always_allow` runs them unapproved. The developer can also watch the session's events.